The pia-generation skill in the privacy-legal plugin of Anthropic's claude-for-legal repository names three handoffs for a Privacy Impact Assessment (PIA). The product team receives a conditions list with concrete actions, owners and deadlines, never something like "improve security." The reg-gap-analysis skill tracks the policy update if the PIA uncovered a policy inconsistency. Sign-off goes to whoever the plugin's config CLAUDE.md says approves PIAs.